Claude Fable 5.2 was among the models that Netomi used for primed reasoning, according to Netomi CEO Puneet Mehta. Primed reasoning is the part of Netomi's Agentic Digital Experience (ADX) product that works through much of a brand's complexity in advance. Mehta said the conclusions were kept in Netomi's digital world model, a structured graph of the brand's products, content, policies, and actions and the relationships between them.